Choosing among the related Claude Code products starts with the need. If every pull request should be reviewed automatically and you would rather not write a workflow, the product is Code Review. If sessions should run on cloud infrastructure rather than locally, that is Claude Code in the cloud. If your GitHub is self-hosted, look to the GitHub Enterprise Server integration. All three are separate from the Claude Code GitHub Action, `claude-code-action`, which you set up with workflow files in a repository.